**Q: I figured the "Human:" and "Assistant:" labels in a Text Completions prompt were just a style convention. Can I leave them out and send plain text?**

No, they were more than style. As recorded in the evaluation answers of the Claude Cookbook guide "Retrieval augmented generation" (July 2, 2024), a prompt sent to Anthropic's Text Completions API without the `\n\nHuman:` and `\n\nAssistant:` turns resulted in an API error. These markers indicate where the human's input starts and where the assistant's response starts. Each one begins with two newline characters, written `\n\n`, directly before the word `Human:` or `Assistant:`.